A startup's platform engineer is tidying up spending caps in the company's Claude Console organization. An old cap on a prototype workspace is now in the way, and he also sees a limit marked `usage_tier` that he would like gone in the same sweep.

The Claude API's Delete Spend Limit endpoint, in the beta organization group, handles part of that list. For a Claude Console organization, `DELETE /v1/organizations/spend_limits/{spend_limit_id}` deletes organization limits and workspace limits, so the prototype workspace's cap qualifies once he puts its ID in the path. The `usage_tier` limit is different: this endpoint does not delete it, and his sweep should skip it.

One condition affects his planning. Deleting organization and workspace limits through the API is in an early access preview.